Cyber Verification Program requests are left out, and two things must be true of the vendor: it has Legacy zero data retention (Legacy ZDR), and it has finished its own steps with Anthropic. Within those limits, a company approved after applying from a vendor's link can have Covered Models (the models for which data retention is required) run under the vendor's Legacy ZDR when it uses Claude in that vendor's product. Anthropic calls this benefit the data retention exemption.